A tax-season rush hits a document scanning app every spring, and its users work late, sending questions at 2 a.m. The support manager's fix has been an on-call rota plus temporary hires who need training just as the queue peaks. A developer is asked whether software could take part of the load.

Two of Anthropic's indicators for automating portions of customer support with an LLM (large language model) such as Claude apply here. The first is a 24/7 availability requirement: staffing human agents for continuous coverage can be costly and challenging, while Claude provides support at all hours without fatigue. The second is rapid scaling during peak periods: Claude can handle sudden increases in query volume without additional staff being hired and trained.

Both signs point to a support chatbot on the Claude API that handles part of the process, including overnight questions and the spring surge.